# Worked example: one upkeep round and its check-in

Suppose a team is using Anthropic's single-agent-loop-kit and has turned several subagents into skills and tools inside its main agent. It reaches the kit's upkeep step with three edits in mind: deleting two contradictory rules from the system prompt, removing a skill, and rewriting one tool description. The skill was chosen because `/skill-doctor`, which shows each skill's context cost and how often it is used, showed that nobody loads it.

**Packaging the edits.** All three edits change what every task sees, so the kit has the team gather them into one change. That change gets its own variant, a version of the system to be scored on the eval. Before the run, the team checks in on the run's size. The variant is then compared with the last kept variant, and the round ends in one of three decisions: keep, fix or revert.

**Recording ownership.** The team also copies the kit's template `templates/CONTRIBUTING-skills.md` into its repo and adapts it, which settles who owns what in the shared agent.

**The final check-in.** The step closes with a report of four items:

1. what was deleted, here the two rules and the unused skill;
2. what the prompt audit, `/claude-api prompt-audit`, proposed;
3. the comparison for the round;
4. the ownership file.

**Is the plan finished?** Imagine that one row of the plan is unticked because the team has decided to leave it unchanged. The kit treats a plan as finished when every row is ticked or has a written reason for staying as it is, so this plan is complete once the team writes down its reason for that row.